A publishing platform's Claude organization stores data outside the US and also isn't enabled for cloud sessions. A developer writing tests for a Slack admin tool needs to know which error an attempt to add a plugin will produce.

The Claude Tag API (beta, Claude Enterprise organizations only) resolves overlapping restrictions on Bundle changes by order. The first description that matches the organization determines the response:

1. Restricted compliance configuration, such as zero data retention
2. Uses a customer-managed encryption key (CMEK)
3. Approved for CMEK, or such a key can't be ruled out
4. Data stored outside the US
5. Not enabled to run Claude's sessions in the cloud

This organization matches items 4 and 5, so item 4 wins. Adding returns `503` on every try instead of `403` `remote_sessions_not_enabled`. One error can thus hide a later restriction, and the Anthropic account team can state what the organization can change.